**Question: Code Review offers "Once after PR creation" and "After every push". What triggers each of them?**

Both are options of a repository's **Review runs** setting in Claude Code Review.

**Once after PR creation** starts a review when a pull request is opened, reopened, or marked ready for review. Despite the name, reopening a pull request also triggers a review.

**After every push** starts a review on pushes to the pull request branch. It catches new issues as the pull request evolves, and it auto-resolves threads when you fix the issues that were flagged. This option runs the most reviews, and more frequent reviews cost more.

Under either option, automatic reviews skip drafts and pull requests from forks.